**How to read a Claude Tag Bundle from Terraform**

The Anthropic Terraform provider, which is in public beta, offers the data source `anthropic_beta_claude_tag_bundle` for fetching one Claude Tag Bundle, a named set of access for Claude in Slack, by its identifier.

1. Use `source = "anthropics/anthropic"` for the provider and run `terraform init`, which installs it from the Terraform Registry. That address is the only official one, and a provider installed from any other address could read your Anthropic credentials.

2. Declare the data source, replacing the placeholder with your Bundle's identifier:

```hcl
data "anthropic_beta_claude_tag_bundle" "example" {
  bundle_id = "capp_..."
}
```

3. Leave the Claude Tag beta value out of the block. The data source puts `experimental-claude-tag-2026-10-21` in the `anthropic-beta` header every time. Set the optional `betas` argument, a List of String, only when further header values are needed. Those values are sent in addition to the fixed one and to any `betas` set on the provider itself.

4. Read the results. All six read-only attributes are Strings:

| Attribute | Content |
|---|---|
| `id` | The Bundle's identifier |
| `display_name` | The Bundle's name, always set |
| `description` | What the Bundle is for, null when it has none |
| `instructions` | Instructions for Claude, null when it has none |
| `created_at` | Time the Bundle was created |
| `updated_at` | Time of the last change to the Bundle |

Any expression that uses `description` or `instructions` should allow for a null value, while `display_name` can be relied on to be present.